**The `pr-check` example skill**

`pr-check` is an example custom skill from the skills reference of the claude-code-setup plugin in anthropics/claude-plugins-official. It reviews a pull request against a project-specific `checklist.md` kept beside SKILL.md. The setting `disable-model-invocation: true` makes it user-invoked only, and `context: fork` runs it in an isolated subagent. Two shell commands inject the diff and the description before Claude reads the skill:

```yaml
---
name: pr-check
description: Review PR against project checklist
disable-model-invocation: true
context: fork
---

## PR Context
- Diff: !`gh pr diff`
- Description: !`gh pr view`

Review against [checklist.md](checklist.md).

For each item, mark ✅ or ❌ with explanation.
```